A genealogy website transcribes family-tree notes with Claude and is trialing both Google Cloud routes side by side. Its PHP developer wrote one helper that takes a class name and builds either client with the same call.

One shared call does not match how the Anthropic PHP SDK creates these clients, so the helper needs two branches. For Claude Models on Google Cloud (Google managed), `Anthropic\Vertex\Client` comes from the static method `::fromEnvironment()`. For Claude Models on Google Cloud (Anthropic managed), the beta `Anthropic\GoogleCloud\Client` is instantiated with `new`:

```php
$client = new Anthropic\GoogleCloud\Client(workspaceId: $workspaceId);
```

That second branch also requires `google/auth`, a soft dependency, meaning an extra package that this particular client needs. The workspace ID can instead come from the `ANTHROPIC_GOOGLE_CLOUD_WORKSPACE_ID` environment variable.